**`BUILTIN_TOOL_NAMES`, `LEGACY_TOOL_NAME_ALIASES` and `addPlugins`**

`BUILTIN_TOOL_NAMES` and `LEGACY_TOOL_NAME_ALIASES` are exports that the TypeScript Claude Agent SDK added in version 0.3.301. The first holds the public built-in tool names and the second holds their earlier names. Both were provided for checking permission rules and tool settings. `addPlugins`, from the same release, was added to `Query.reloadPlugins()` and lets a host load more plugin folders into a session that is already running.